# What a Skill Is in a Claude Code Plugin

Anthropic's GitHub repository anthropics/claude-plugins-official contains the plugin-dev toolkit, a set of seven skills for building Claude Code plugins. One of them, skill-development (version 0.1.0), offers guidance on creating effective skills for such plugins. Its description says it should be used when a user wants to "create a skill", "add a skill to plugin", "write a new skill", "improve skill description" or "organize skill content", or needs guidance on skill structure, progressive disclosure or skill development best practices.

The skill-development skill defines skills as modular, self-contained packages that extend Claude's capabilities through specialized knowledge, workflows and tools. It likens them to "onboarding guides" for specific domains or tasks. In its account, a skill turns Claude from a general-purpose agent into a specialized one, equipped with procedural knowledge that no model can fully possess.

It names four things that skills provide. Specialized workflows are multi-step procedures for specific domains. Tool integrations are instructions for working with specific file formats or APIs. Domain expertise covers company-specific knowledge, schemas and business logic. Bundled resources are scripts, references and assets for complex and repetitive tasks.

On disk, a skill is a directory. The one mandatory file is `SKILL.md`, which has two required parts: YAML frontmatter, a metadata block at the top of the file that must carry the fields `name` and `description`, and instructions written in Markdown. The bundled resources are optional and go in three subdirectories named `scripts/`, `references/` and `assets/`.